**What `write` and `edit` report during a memory conflict**

`write` and `edit`, the file tools that a Claude Managed Agents (beta) agent uses on memory files, report success during a sync conflict in a self-hosted sandbox. A conflict arises when the agent changes a file whose copy in the memory store also changed since the last sync. The tool call completes normally, no error is sent to the agent, and the store's version replaces the local change at the next sync. Recovery consists of reading the file again and re-applying the change.